The Features overview is the starting point for confirming that a Claude Platform feature works on `bedrock-mantle`, the Messages API endpoint of Claude in Amazon Bedrock. Find the feature there, open its page, and read the Availability section. That section does not use the endpoint name. It refers to `bedrock-mantle` as "Amazon Bedrock", so that is the entry to look for.